**`client.beta.memory_stores.*` and its separate beta header**

`client.beta.memory_stores.*` covers the memory store endpoints of Claude Managed Agents (beta), and these calls carry their own beta value:

```
anthropic-beta: agent-memory-2026-07-22
```

It replaces `managed-agents-2026-04-01`, the value used for agents, environments, sessions, vaults, deployments and deployment runs. The SDK sets the memory value automatically. The two must not be combined: a memory store request that sends both beta headers gets a 400 error.